**`setMcpServers()` and the stdio, HTTP and SSE servers it names**

`setMcpServers()` in the TypeScript Agent SDK handles a named stdio, HTTP or SSE server by its history, outside a cloud session:

- Added by an earlier call, identical config: the connection and tools are kept, and the server is in neither `added` nor `removed`.
- Added by an earlier call, changed config: Claude Code reconnects it with that config and lists it in `added`, not in `removed`.
- Not added by any earlier call: Claude Code adds it and lists it in `added`, or in `errors` if it refuses the server.

These lists are fields of the returned `McpSetServersResult`.